The design-critique skill, part of the Design plugin in Anthropic's anthropics/knowledge-work-plugins repository, spells out how Claude should obtain the design under review. When the user provides a Figma URL, Claude is told to pull the design from Figma. When the user references a file, Claude is told to read that file. In any other case, the instruction is to ask the user to describe or share their design.